"Balance Logic and Technology" is the fifth key principle in the Intuition Pumps skill of Anthropic's bio-research plugin. It states: "Novel biology can come from new tools OR clever application of existing tools." The skill's framework illustrates the two terms with measurement: developing tissue-clearing techniques counts as technology, and using tissue clearing to study liver fibrosis counts as logic.